**Summarizing history when the server can't do it for you**

Some models don't support the Claude API's server-side compaction, and some developers want full control over how history is summarized. For those cases Anthropic suggests watching the response usage field after every call and acting once total input tokens pass a chosen limit, such as 90% of the context window. At that point a summarizer model receives the conversation, with the same compaction prompt serving as its system prompt. The agent then resumes from the summary and a few recent screenshots in place of the old messages. Anthropic's May 13, 2026 guidance calls this client-side compaction.